"Manage user profiles" is the Claude API path for profiles that already exist. A user profile represents one end customer, a customer who uses Claude through your product or platform. Two events lead to this path. One starts with the customer, whose details change after you created the profile. The other starts with Anthropic, which restricts or bans one of your user profiles.